**Q: Am I right that the `USER agent` line in the Long-Horizon Coding Agent Demo's Dockerfile is there because of Claude Code's permissions flag? I was tempted to drop it and run as root.**

You're right, so leave it in. The onboarding guide in Anthropic's archived riv2025-long-horizon-coding-agent-demo repository says that `bypassPermissions` requires a non-root user, because the Claude Code CLI refuses `--dangerously-skip-permissions` when running as root. The Dockerfile creates a non-root user named `agent`, with UID 1000, specifically for this reason. On the line you were considering removing, the guide is explicit: "Don't change the `USER agent` line in the Dockerfile." Running the container as root would trigger the CLI's refusal of that flag.